A 1-page summary for an executive briefing, the full findings for a detailed analysis, and a comparison matrix versus competitors are the three uses that a competitive analysis report should suit in the research-agent demo of Anthropic's anthropics/claude-agent-sdk-demos repository. The agent is asked to create a report on the chosen company or product that fits all three. That request appears in the "Output Format" part of the demo's `/competitive-analysis` slash command.